**Adopting MCP tasks one operation at a time**

A Model Context Protocol server did not have to support tasks everywhere at once: it could start with its high-value operations and expand over time based on actual usage patterns. This worked because a request type without task support is simply processed as usual, with the task metadata ignored, and the choice of supported requests rests with the server. Neither a protocol change nor version negotiation is involved. The approach follows from the generic task primitive in SEP-1686 (Tasks, 2025-10-20), preserved as history of the experimental feature in MCP's `2025-11-25` specification.